Priya maintains a homework-help bot and keeps rewording its prompt. After each change she pastes two or three questions into Claude, reads the replies, and decides by feel whether the new version is better. Last week she could not say which of her drafts had worked best.

What she needs is a prompt evaluation pipeline, the pattern taught in Python in the Claude Academy course "Claude with Amazon Bedrock". It starts from a dataset of test cases, each one a task such as "What's 2+2?", and handles every case in four steps:

1. Take the test case from the dataset.
2. Merge it with the prompt template, which is the prompt with a placeholder for the task.
3. Send the merged prompt to Claude.
4. Pass Claude's output to a grader, the component that assigns a score.

Priya can then put each prompt draft through the same set of questions.